**Disabling Access Transparency: log retention and access**

Disabling Access Transparency removes nothing from your organization's transparency log (beta), the append-only, signed record of Access Transparency events that Anthropic serves through the Compliance API. The endpoints you used before still serve it, so your verification routine should carry on unchanged. Should the organization enable Access Transparency again, Anthropic continues the existing log. Consistency proofs, which show that a later checkpoint extends an earlier one, reach across the period when the feature was off.